# Worked example: a TypeScript transcript viewer on `@anthropic-ai/sdk` v1

A transcript viewer lists Claude conversations, tags each stored message with an ID, and shows which kinds of block a message contains. Upgrading to `@anthropic-ai/sdk` 1.0.0, which sends API version `2026-10-21`, takes three edits, because `MessageParam` and `BetaMessageParam` are now unions of user, assistant and system types.

**Edit 1: the stored type.** The viewer declared this:

```typescript
interface StoredMessage extends Anthropic.MessageParam {
  id: string;
}
```

TypeScript doesn't let an interface extend a union, and it doesn't let a class implement one. An alias keeps all three roles available:

```typescript
type StoredMessage = Anthropic.MessageParam & { id: string };
```

Had the viewer stored one role only, naming that role's type would have worked too.

**Edit 2: the block labels.** For beta messages, the old code assumed that anything other than a string was an array:

```typescript
const types =
  typeof message.content === "string" ? [] : message.content.map((block) => block.type);
```

A beta system message is allowed to have no content, which makes `undefined` a third possibility. Asking for an array covers every case:

```typescript
const types = Array.isArray(message.content) ? message.content.map((block) => block.type) : [];
```

**Edit 3: a parameter type.** A rendering function for user and assistant bubbles took `BetaMessageParam["content"]`. That indexed type now includes `undefined`, so the function takes `BetaMessageContentParam` instead.

A port of the viewer to another language would meet the same gap: `BetaMessageParam.Content` can be `null` in the C# SDK v13, and Java v3 returns `Optional<BetaMessageContentParam>` from the beta `content()` but a plain `MessageContentParam` outside beta.